# Troubleshooting: sign-in fails in the exchange with the identity provider (Claude for Government)

These four pages in Claude for Government point to the exchange with the agency's identity provider. The assertion is the provider's SAML statement about who signed in.

## "Invalid signature in response from identity provider"

**Causes:** the provider is not signing the assertion, which is required once the SAML section has been saved; the signing certificate has expired; or the certificate differs from the one in the saved metadata.

**Fix:** when the assertion is unsigned, configure the provider to sign it and leave Claude for Government as it is. In the certificate cases, renew the certificate if it expired, then paste the new metadata under Connect with SAML.

## "Login timeout. Please sign in again."

**Causes:** if this appears immediately after the person signs in at the provider, the SAML response may have arrived outside its validity period or named the wrong audience.

**Fix:** check the clock on every identity provider server that the agency runs. Then set the audience in the provider to the tenant's **SP Entity ID / Audience**.

## Email address missing

**Cause:** the provider's response contained no email address.

**Fix:** add an email attribute or claim in the identity provider, or name it under Attribute mapping.

## Sign-in not completed

**Causes:** the sign-in was canceled, or the exchange with the provider failed.

**Fix:** run **Test sign-in**. It names the likely cause.